**Can any teammate click through the approval when we test Linked billing?**

Our app isn't live yet. I figured anyone who belongs to our second Claude organization could approve the link for it.

**Answer:** No, membership alone isn't enough. In Linked billing, a beta feature on the Claude API, that second organization is your test customer, and the person who approves for it is the test user. Two conditions apply to that person:

- They hold the Admin or Billing role in the test customer's organization.
- They're on your app's **Test users** list, because only people on that list can link the app until it's live.

Pick someone with one of those roles and add their Claude email address to **Test users** before they try to approve.